**Quick one: full model list for compaction and preserved thinking on Claude Platform on AWS?**

Seven models, all in beta through the Messages API:

- Fable: Claude Fable 5.2 and Claude Fable 5.1
- Opus: Claude Opus 5.6 and Claude Opus 5.5
- Sonnet: Claude Sonnet 5.6 and Claude Sonnet 5.5
- Haiku: Claude Haiku 5.5

With these models, the API can summarize older messages while thinking blocks in the turns you keep afterward stay valid, provided conditions hold such as sending the kept turns unchanged. No Claude Mythos model is on the list. Don't confuse this platform with Amazon Bedrock, which has its own four-model list. The feature requires the `compact-2026-09-04` beta header.